The product lead at a health software team has five projects on her roadmap: spotting missed screenings, flagging drug side effects, matching patients to trials, gathering evidence for insurer approvals and feeding a disease registry. Each one starts by reading facts out of doctors' notes, and she would rather not design five separate readers.

The clinical-note-extract skill, part of the healthcare plugin in Anthropic's anthropics/healthcare GitHub repository, describes itself as the extraction primitive that care-gap reasoning, adverse-event detection, trial-eligibility screening, prior-authorization evidence assembly and registry abstraction sit on. A primitive here is the shared base step beneath those tasks. The skill turns notes into records against a user-defined schema, citing a span of note text for each value and giving an explicit null for each absence. By the skill's own account, her five projects rest on that same extraction.